To stop accidental pushes, a web developer on Windows with Git Bash installed adds the deny rule `Bash(git push *)` to her Claude Code settings. In her next session, Claude no longer runs PowerShell commands, and she saw no message explaining why.

Claude Code does this on purpose. On Windows with Git Bash, denying Bash in a settings file or with `--disallowedTools` also turns off the PowerShell tool for the session. That tool has its own permission rules, so a `Bash` rule doesn't restrict it, and leaving it on could let Claude run the denied command there. A scoped rule like hers turns off only PowerShell, without a warning. A rule that removes the whole Bash tool, such as a bare `Bash`, turns off both and leaves Claude with no shell tool. Setting `CLAUDE_CODE_USE_POWERSHELL_TOOL=1` or adding a scoped `PowerShell` rule keeps PowerShell on.